**Code review checklist: the video path of a Zoom Video SDK WinForms app**

A WinForms app using the Zoom Video SDK for Windows renders frames itself, with a C++/CLI wrapper called `ZoomSDKManager` converting them into bitmaps. The checks below compare an implementation against the patterns in the Zoom plugin's UI Integration Guide (anthropics/knowledge-work-plugins repository).

**Is the managed wrapper protected from garbage collection?** In the guide, the native callback class `VideoPreviewHandler` inherits from `IZoomVideoSDKRawDataPipeDelegate` and holds the wrapper in `gcroot<ZoomSDKManager^> m_managedHandler`. That gcroot member stops the wrapper from being collected and lets native callbacks become managed events.

**Are pixels written through locked memory?** The wrapper's `ConvertYUVToBitmap` makes a `Bitmap` in `PixelFormat::Format24bppRgb`, locks it using `LockBits` with `ImageLockMode::WriteOnly`, and writes via the `Scan0` pointer. The guide's claim is that this is 100x faster than `SetPixel`.

**Is the bitmap unlocked?** `UnlockBits` is called before the method returns.

**Is the byte order BGR?** The bitmap format puts blue first. Blue belongs at offset `y * stride + x * 3 + 0`, green at +1 and red at +2.

**Does display happen on the UI thread?** Marshaling to the UI thread is mandatory. The C# handler `OnPreviewVideo` tests `InvokeRequired`, and when it is true calls `BeginInvoke(new Action(() => OnPreviewVideo(sender, e)))` and returns.

**Is the previous image released?** Before setting the PictureBox's `Image` to `e.Frame`, the handler calls `_selfVideoPanel.Image?.Dispose()`.